**I help run our team's shared inbox and I also have an archive mailbox full of old mail. Will Claude find messages in both?**

Only in the shared one. With a work or school account, the Microsoft 365 connector for Claude lets you search shared mailboxes where you've been granted delegate access in Microsoft 365, whether that's full access or delegation at the folder level. That access is read-only and comes through the `Mail.Read.Shared` permission.

Your archive is a different story. The connector's email search doesn't reach a user's separate Online Archive mailbox, also called the In-Place Archive, so messages stored there won't appear in Claude's search results.